Picture a multiagent session in Claude Managed Agents (beta) with two agents. One has 300 skills (file-based packages of expertise) attached, the other has 250, and 100 of them are common to both. Duplicates are removed before counting, so the session holds 450 distinct skills, not 550. That total fits, because the limit of 500 skills is measured per session over the deduplicated set from all its agents.